**Q: Writing a serializer for Claude responses. Which parts of an assistant turn can I safely omit when replaying it?**

None, on models with preserved thinking such as Claude Fable 5.1 or Claude Haiku 5.5. Send the Claude API the whole `content` array of each response, with the blocks in their original order.

That includes thinking blocks whose text is empty. Such a block is complete: its `signature` field holds the reasoning in encrypted form. Serializers, filters, and stream parsers are all places where this can break, so check that yours returns every block it received. One case differs. A turn that holds a `fallback` block has its own rule, so handle those turns separately.